Lena, the Claude marketplace plugin from Extuitive for paid social on Meta, accepts ad assets in two ways. Users can upload the assets themselves, or they can send one-time upload links to clients and production partners. According to the listing, the files land in the user's shared library and ad account, where they are ready to publish.